**Finding a marketplace that takes uploads**

A team wants its CI system to publish each tagged plugin build and control the timing of release to members. If the plugin lives in a Git-synchronized marketplace, uploads are not accepted and the workflow does not apply. It needs an organization-owned plugin in a `manual` marketplace, plus a key holding the `read:plugins` and `write:plugins` scopes. In the Claude Enterprise Plugins API, filtering the marketplace list by owner and source shows where such a pipeline can upload: `GET /v1/organizations/plugin_marketplaces?owner_type=organization&source=manual`.